A procurement director hears that her legal team has recorded its negotiating positions in Anthropic's commercial-legal plugin. She asks which clauses are covered for supplier deals and whether those positions simply copy what the company offers its customers.

In the plugin's practice profile, from the claude-for-legal repository, the sales-side playbook (company as vendor) and the purchasing-side playbook (company as customer) have the same six subsections: Limitation of liability, Indemnification, Data protection, Term and termination, Governing law and venue, and "The one thing," the named deal-breaker. The headings match, but the content differs. The purchasing side is calibrated to "what we accept from vendors, not what we offer customers."

If that side hasn't been built, the profile shows a pointer in place of the subsections:

```
[Not configured — run /commercial-legal:cold-start-interview --side purchasing to build it]
```